The host `mcp.windsor.ai` is what the Windsor.ai for CRM plugin connects to. That plugin, listed in the Claude marketplace, lets users report on and update CRM (customer relationship management) systems such as HubSpot and Salesforce from Claude through Windsor.ai. Among the components that come with it, the one that makes the connection to `mcp.windsor.ai` is a connector named Windsor Crm.